# Code review: moving a service to version 0.3.0 of the Anthropic SDK for Rust

The pull request under review upgrades a Rust service to version 0.3.0 (2026-12-18). Three comments came back.

**Comment 1: reading unknown fields.** The branch still calls `field()` and `extra_fields()` on SDK types. Version 0.3.0 removed both from the types. To read a field that the SDK does not know, convert the value and index into it:

```rust
serde_json::to_value(&value)?["name"]
```

Calling `unvalidated()` on the call is the other route. The program then needs the `serde_json` crate, so add it as a dependency. Nothing is lost in round trips, because unknown fields are still kept and sent back with the value.

**Comment 2: request ids.** The logging code asks an `Unvalidated` for the request id of the call. In 0.3.0, `Unvalidated` lost its own `field()`, `header()`, `request_id()` and `request_workspace_id()`. Headers and the request id come from `with_response()` or `raw()`. Be careful with the names: the getters on `Unvalidated` that used to end in an underscore were renamed `field()`, `header()`, `request_id()`, `fallback_from()` and `drag_from()`, so three of the old names still exist but belong to different getters.

**Comment 3: MCP tool results.** The handler treats every item in `mcp_tool_result` content as text. Version 0.3.0 added images in MCP (Model Context Protocol) tool results, and in the beta types each item became either a text block or an image block. Check each item's type before using it, and send `mcp-client-2026-11-21` in place of earlier MCP beta headers.